A head of research wants the conclusion of each valuation in one consistent summary that she can review before anything goes out. Step 6 of the Task 3 workflow in the initiating-coverage skill, part of anthropics/financial-services, produces an investment recommendation block.

It states the current price with its date, a 12-month price target, the upside or downside percentage, a rating, the valuation methodology with method weights, and the time horizon. The made-up example begins:

```
Current Price:          $42.00 (as of [Date])
Price Target:           $59.00 (12-month)
Upside/(Downside):      +40.5%

Rating:                 BUY / OUTPERFORM
```

Its methodology line cites DCF (50%), trading comparables (40%) and precedent transactions (10%). The repository's README says that nothing in it constitutes investment advice, that the agents draft analyst work product for review by a qualified professional, and that every output is staged for human sign-off.